**Doesn't `client.beta.files` cover the Managed Agents header, since it says "beta"?**

*I want only the files from one Claude Managed Agents session, so I'm passing `scope_id` to `files.list` in TypeScript. The SDK handled headers for my session calls, so I assumed this is handled too.*

Not on this call. Filtering `files.list` by `scope_id` requires the beta header `managed-agents-2026-04-01`, and `client.beta.files` does not add it, even though the Anthropic SDK sets it automatically on namespaces like `client.beta.sessions`. Supply it through `betas`, next to the filter:

```typescript
client.beta.files.list({
  scope_id: session.id,
  betas: ["managed-agents-2026-04-01"],
});
```

Here `session.id` is the ID of the session whose files you want. The Files API is otherwise out of beta and needs no header; session-scoped listing is the exception.